**Q: Automating the web MCP Inspector with a deep link. How do I tell "link refused" from "connection failed"?**

Read two attributes on `[data-testid="connection-status"]`, part of the MCP Inspector's stable automation contract. A deep link is an Inspector URL with parameters such as `serverUrl` and `autoConnect`.

- `data-deeplink` reports on the link: `parsed`, `rejected` or `none`. The value `rejected` means a deep link was refused, while `none` means no deep link was given.
- `data-status` reports on the connection: `disconnected`, `connecting`, then `connected` or `error`. The detail for an error is in `data-error-message`.

A refused link therefore shows in `data-deeplink`, and a failed connection shows in `data-status`. Poll these attributes instead of sleeping.